# Briefing for teams using Brand Voice guideline generation

**Subject:** the guideline-generation skill in Brand Voice, Tribe AI's plugin for Claude Cowork, found in Anthropic's knowledge-work-plugins GitHub repository.

**What it draws on.** The skill ships with two reference files. Claude follows `references/guideline-template.md` for the layout of the guideline document; that file is the full output template, covering every section, the field definitions and formatting guidance. For rating how well supported each part of the guidelines is, Claude uses `references/confidence-scoring.md`, which holds the scoring methodology, thresholds and examples.

**How it handles private details.** The skill instructs Claude to apply privacy constraints during the whole generation workflow rather than only when output is produced. All examples must have customer names and contact information redacted. Transcript excerpts have their company names anonymized if that is requested. Sensitive information that turns up during processing gets flagged.

**Where the result goes.** The default save location is `.claude/brand-voice-guidelines.md`, inside the user's working folder. Saving is step 8 of the workflow, named "Save for Future Sessions".

**What the team is offered next.** Once the file is saved, the skill has Claude propose three next steps. The user can review the guidelines section by section, begin producing content with the `/brand-voice:enforce-voice` command, or resolve the open questions that the skill raised about ambiguities it could not settle.